**Running Claude Code sessions, subagents and agents in isolated git worktrees**

Isolation in a git worktree reached three levels of Claude Code over two days in February 2026. An agent can declare it in its definition with the line below, supported from version 2.1.50 (February 20, 2026).

```
isolation: worktree
```

A subagent can work in a temporary git worktree by using `isolation: "worktree"`, which version 2.1.49 introduced on February 19, 2026. For starting Claude itself in an isolated worktree, 2.1.49 provided a command-line flag, written `-w` or `--worktree`.